**`unstable_v2_prompt()`**

`unstable_v2_prompt()` was the V2 function for simple single-turn queries that did not need a session. It exists in TypeScript Agent SDK 0.2.x or earlier and was removed in 0.3.142. It took the prompt text and an options object, and the answer was read from `result.result` after checking that `result.subtype` was `"success"`.

```typescript
import { unstable_v2_prompt } from "@anthropic-ai/claude-agent-sdk";

const result = await unstable_v2_prompt("What is 2 + 2?", {
  model: "claude-opus-4-7"
});
if (result.subtype === "success") {
  console.log(result.result);
}
```